**Headers on MCP Streamable HTTP POST requests**

A client that sends POST requests over the Streamable HTTP transport of the Model Context Protocol (MCP) faces a header requirement introduced by SEP-2243 in the specification revision of 2026-07-28. The standard headers that became mandatory are `Mcp-Name` and `Mcp-Method`. For cases where a tool parameter should supply a custom header, that revision added a mechanism called `x-mcp-header`.